An office manager wants to browse her meeting-notes skill's test results in a browser and asks whether someone has to build a web page for that.

Nobody does. The skill-creator skill in Anthropic's claude-plugins-official repository says to use `generate_review.py` and that there is no need to write custom HTML. Claude launches the viewer in the background with both the qualitative outputs and the quantitative benchmark:

```bash
nohup python <skill-creator-path>/eval-viewer/generate_review.py \
  <workspace>/iteration-N \
  --skill-name "my-skill" \
  --benchmark <workspace>/iteration-N/benchmark.json \
  > /dev/null 2>&1 &
VIEWER_PID=$!
```

The last line stores the process ID, which is used later to stop the server with `kill $VIEWER_PID 2>/dev/null`. For iteration 2 and onward, the command also takes `--previous-workspace <workspace>/iteration-<N-1>`, which points to the prior round of results.